**Incident review (hypothetical): the write succeeded and the branch office lost access**

*Background.* An organization had its IP allowlist on, so only listed addresses were admitted. A script managed the list through the Claude Admin API's beta IP allowlist endpoints.

*What happened.* The list held `198.51.100.0/24` (data center) and `203.0.113.0/24` (branch office). An engineer wanted to add `2001:db8::/48` and sent `POST /v1/organizations/ip_allowlist` from the data center with the data center range, the new range, and a current `ip_ranges_version`. The write was accepted. Minutes later, branch applications started receiving 403 responses.

*Why the branch was dropped.* The endpoint replaces the whole list. `ip_ranges` must name every range to keep, and anything absent is removed.

*Why the API allowed it.* Its single lockout check is that the new list still contains the address sending the request, and it runs only while the allowlist is on. The data center was kept, so the check passed.

*Why it surfaced late.* Changes, removals included, can take up to 15 minutes to reach traffic, and some Claude Enterprise connections take longer.

*Recovery.* The repair had to be sent from the data center, because API requests must come from a listed address while the allowlist is on, with IPv4 and IPv6 each needing their own range. Restoring the branch range worked. It would have failed for a removed range that is over the allowlist limits, which can't be added back.

*Actions.* Build each write from a fresh read. Before the first write, confirm a way back in by checking `enforcement.admin_access` (for example `{ "type": "any_address" }`), which appears when `enforcement.type` is `enabled`. Monitor 403 responses after every change.